# Questions about deploying and testing the local Microsoft 365 connector

**Where does an admin add it?** Claude Desktop on 3P has two interfaces for its on-device Microsoft 365 server. The Enterprise Admin Console path is **Organization settings > Desktop 3P > Connectors**, then **Add** under **Managed MCP servers**. The in-app configuration window path is **Connectors**, then **Add server**. Both list **Microsoft 365** under **Built-in servers**.

**Can the entry be written by hand?** Yes. In JSON or a plist, add this to `managedMcpServers`, with `clientId` holding the Application (client) ID of the Microsoft Entra app registered for local mode:

```json
{
  "name": "Microsoft 365",
  "server": "microsoft365",
  "tenantId": "DIRECTORY_TENANT_ID",
  "clientId": "APPLICATION_CLIENT_ID_FROM_STEP_1"
}
```

**Does saving deploy it?** That depends on the interface. **Save changes** in the admin console deploys the configuration. **Save Changes** in the configuration window is followed by deployment through your device-management tool.

**How do the two tests differ?** **Test this connection**, selected in the configuration window before saving, verifies that the server starts and lists its tools. **Test permissions**, offered in that window from Claude Desktop 20.3155.0, has you sign in to Microsoft and reports which permissions still lack approval and which tools can't work without each one.

**Does Test permissions run on a device that received the entry centrally?** It does in Claude Desktop 20.10192.0 or later, whether the entry came from the Enterprise Admin Console or from device management.

**Must the test be rerun after approving permissions?** If you reached Microsoft's approval page through the link in the test's result, returning to the configuration window triggers a fresh check automatically.